# How to list admin changes that affect members

This procedure builds a readable timeline from the Compliance API activity feed, covering invites, members list exports, profile picture removals and efficient mode.

**1. Request the relevant types.** Pass them in `activity_types[]`, and leave out `exclude_activity_types[]`, because the two parameters cannot be combined.

```
GET /v1/compliance/activities?activity_types[]=org_member_invites_enabled&activity_types[]=org_member_invites_disabled&activity_types[]=org_members_exported&activity_types[]=org_member_avatar_removed&activity_types[]=org_model_low_agentic_mode_updated
```

**2. Page to the end.** A short page is not necessarily the last one. Stop only when `has_more` is `false`.

**3. Label the records whose type is the whole message.** Three of these activities have nothing beyond the common fields `type`, `actor`, `id`, `created_at`, `organization_id` and `organization_uuid`:

- `org_member_invites_enabled`: an admin enabled member invites for the organization.
- `org_member_invites_disabled`: an admin disabled them.
- `org_members_exported`: the organization's members list was exported as CSV.

**4. Read the extra fields on the others.** `org_member_avatar_removed` means that an administrator removed another member's profile picture, and its `user_id` is the tagged ID of the member whose picture was removed. `org_model_low_agentic_mode_updated` means that an administrator turned efficient mode for unified Chat and Cowork on or off for an organization or a role. The name "efficient mode" does not appear in the type string, and the boolean `enabled` says whether the mode is now on.

```python
def label(a):
    t = a.get("type")
    if t == "org_member_avatar_removed":
        return f"picture removed for {a['user_id']}"
    if t == "org_model_low_agentic_mode_updated":
        state = "on" if a["enabled"] else "off"
        return f"efficient mode {state} for {a['principal_id']}"
    return t
```

The Python function above takes one parsed activity and falls back to the type name for records that have no fields of their own.